When a Zoom Video SDK React Native app reconnects or sees a device change, the event deserves handling as a first-class state transition. The same app should use user/session IDs as the keys for its participant state, and it should reconcile each subscribe or unsubscribe transition across its video, audio and share streams. All three points are advice from the partner-built Zoom plugin for Claude, whose Video SDK React Native 5-Minute Preflight Runbook groups them under "Confirm Event/State Handling".